An integration test at a language-tutoring app adds a login for Claude, reads it back, and asserts that the two objects are equal. The test always fails: the token is missing and extra keys have appeared.

This is how the Claude Tag API (beta, Claude Enterprise organizations only) returns a Bundle credential. The response repeats the fields from the add request, but `auth` drops every secret: a `bearer` header's `value`, a `basic` credential's `username` and `password`, or a Google service account `key`.

The extra keys are `type`, which is always `bundle_credential`; `id`, which begins with `apc_`; `bundle_id`, the Bundle's ID; `read_only`, a boolean that is `true` for a read-only credential; and the timestamps `last_used_at`, `created_at` and `updated_at`. A better test compares only non-secret fields such as `display_name` and `allowed_hosts`, and checks the `apc_` prefix.